How do you tell that the server step really finished before moving on? An engineer automating the rollout of a library's interlibrary-loan agent wants a concrete signal to check.

Self-hosted Claude Managed Agents on Kubernetes gives one in a job log. From the release archive's top directory, with the namespaces, Secrets and `cma-server-values.yaml` in place, run:

```bash
helm install cma-server kubernetes/server/chart --namespace cma-server -f cma-server-values.yaml --wait
kubectl -n cma-server logs job/cma-server-environment-default
```

The first command installs the server and creates the environment `default`. It stores that environment's key in the Secret `cma-environment`, which sits in the namespace `cma` rather than in `cma-server`. The second command prints a single line starting with `filled Secret cma/cma-environment`, and the engineer's script can look for that prefix. If this first install fails, run `helm uninstall` for the release before trying again.